A city library's reading-list recommender is refused on its first call to Claude Models on Google Cloud (Anthropic managed), and the developer wonders whether the request ever reached Anthropic. On this platform, Google Cloud checks every request before forwarding it, so a 403 is worked through on the Google Cloud side:

1. Confirm that `claude.googleapis.com` is enabled on the project making the call.
2. Confirm that the caller's IAM role (its Google Cloud access role) allows the request.
3. Read the message. If it says `Permission 'UNKNOWN' denied`, examine the request's path.

The third case can waste time if it's treated like the second. That message means Google Cloud doesn't offer the route that was requested, so no IAM role can grant access to it. The path itself is what the developer has to check.